**What goes in `tools` to turn on web search, and is it only needed on the first call?**

A Claude API request declares the web search server tool (a tool that Anthropic runs) like this, shown in Python:

```python
tools=[{"type": "web_search_20250305", "name": "web_search", "max_uses": 10}]
```

Here `type` is `web_search_20250305`, `name` is `web_search`, and the example sets `max_uses` to 10.

The declaration is needed beyond the first call. If the API pauses a long-running turn and returns `stop_reason: "pause_turn"`, the request that continues the turn must carry this same `tools` value. Defining the list once in a variable and passing it to both requests keeps them identical. A paused turn can end on a search that hasn't run yet, and the API returns a validation error when that tool is missing.